**Records locked, requests stopped, flagged copies unaffected**

Three outcomes follow from one action in Enterprise Frontier Safeguards (EFS, beta) on Google Cloud. Nobody can reach the encrypted records of Claude prompts and responses anymore. The platform's end customers find that their requests stop. Safety Cases and the readable text copies of flagged prompts and responses gain no protection, because the Cloud Storage bucket's own encryption covers those. The action behind all three is disabling the platform's own encryption key, also called a customer-managed encryption key (CMEK). A platform has this control only if it chose to create such a key, which setup does not require.